The Organization and access page, found under **Organization settings** in claude.ai, holds the **Merge organizations** section. The primary owner of a Claude Enterprise organization uses it to link that organization with a Claude Console organization under a shared parent. The section appears only if the organization has both a parent organization and a verified domain. It is hidden for hybrid deployments and when the parent organization is enrolled in Centralized Management.